**Finding what a subagent was asked and which tools it used in Claude Code**

To see the prompt given to a subagent, or the content loaded for a forked skill (one running in a subagent), look at the first message that run emits in Claude Code's `stream-json` output: it is a `user` message. This holds for forked skills and for foreground subagents that are not forks. Tool activity comes next, since Claude Code's default is to emit the run's `tool_use` and `tool_result` blocks. A forked skill started through the Skill tool from the main conversation shows those blocks from v2.1.86 and its opening message from v2.1.265.